**Granting Claude's GitHub identity only what it uses**

Oluwaseun reviews every app installed in his organization's repositories and prefers each to hold the smallest workable set of permissions. A team wants Claude to commit and comment while its model calls go through the company cloud.

When the Claude Code GitHub Action runs with a cloud provider (Amazon Bedrock, Google Cloud's Agent Platform or Microsoft Foundry), a custom GitHub App suits this preference. It carries only the three permissions the action uses, rather than the full set held by the official Claude GitHub App.

Oluwaseun registers a new GitHub App with webhooks disabled, since the integration makes no use of them, and grants three repository permissions:

* **Contents**: read and write
* **Issues**: read and write
* **Pull requests**: read and write

The action then pushes commits and posts comments through that app.